**Missing events and duplicate events compared: two Zoom Chatbot API webhook problems**

The partner-built Zoom plugin for Claude, found in Anthropic's knowledge-work-plugins repository, includes a Team Chat troubleshooting guide called "Webhook Issues (Chatbot API)". It addresses two opposite complaints about webhooks, the event messages delivered to an integration's endpoint: none show up, or the same one shows up again.

| | No events arriving | Duplicate events |
|---|---|---|
| Symptom | The integration receives nothing. | An event is received more than once. |
| What the guide offers | It lists three things to check. | It gives an explanation and a fix. |
| Where to look | The endpoint, the app/account and the verification settings need review. | The code that processes events needs a change. |

Silence calls for an inspection of the setup. The plugin's guide wants the endpoint publicly reachable over HTTPS. It also asks you to confirm that the app/account installed and subscribed is the correct one. Its remaining check concerns verification settings, specifically the secret token and the validation flow.

Repeats call for a different response. The guide explains them by noting that a webhook may be delivered more than one time, and it recommends adding idempotency, meaning that handling an event twice has the same effect as handling it once. Keeping a record of the event IDs already processed is its suggested method, provided such IDs are available.

To choose between the two paths, start from the symptom. An endpoint that gets no traffic leads to the three checks, and an event that arrives twice leads to idempotent handling.